`generatePKCE()` is the JavaScript function that the PKCE (Proof Key for Code Exchange) guide of the Zoom plugin in anthropics/knowledge-work-plugins uses to create PKCE parameters. It relies on the `crypto` module. The verifier is 32 random bytes in base64url encoding, which has no padding, and the challenge is the verifier's SHA256 hash, also in base64url. Both are returned, as `code_verifier` and `code_challenge`.

```javascript
const crypto = require('crypto');

function generatePKCE() {
  const verifier = crypto
    .randomBytes(32)
    .toString('base64url');

  const challenge = crypto
    .createHash('sha256')
    .update(verifier)
    .digest('base64url');

  return {
    code_verifier: verifier,
    code_challenge: challenge
  };
}
```